**Q: Quick check on the QuickDesign CLI: with `--wait`, the timeout is in milliseconds and video gives up sooner than upscales by default, yes?**

Yes on both points. Passing `--wait -o ./out.mp4` makes the QuickDesign CLI block in the foreground, polling the job and downloading the result in one step. `--timeout <ms>` sets the cap in milliseconds. In this foreground mode, the default is 15 minutes for video and 30 minutes for upscale jobs and batches.

The README says that video generations commonly take 5–15 minutes. To allow 30 minutes for a video, pass `--timeout 1800000`.